**Big static material in every Claude request: bad idea?**

*Old habit says keep prompts small. I have research papers with charts, product docs and a mid-sized code base that people want to query.*

Prompt caching changes that habit for content that stays the same. With Claude, you can include complete long-form material, images included, without increasing response latency. Embedding entire documents, whether books, papers, documentation or podcast transcripts, turns them into a knowledge base that users can question directly.

Code calls for a slightly different approach. For a coding assistant's auto-complete and code base Q&A, keep the relevant sections or a summarized version of the code base in the prompt. In every case, place the material at the beginning and keep it identical between calls, because cache hits require an exact match.